**Support reply: "My channel count doesn't match Slack"**

> Our Go job calls List Slack Channels in the Claude Tag API and gets far fewer channels than the workspace has. Several of the ones it does return were never sent to the API by us. Is the list broken?

Both observations are expected in the Claude Tag API, which is in beta (header `experimental-claude-tag-2026-10-21`) and limited to Claude Enterprise organizations.

The count is lower because the API lists only channels that are set up, which means that Claude Tag holds a settings record for them. The complete inventory of a workspace's channels lives in Slack, so get it from there.

As for the unfamiliar entries, your job isn't the only way a channel gets a record. A colleague may have set the channel up in claude.ai, or Claude may have been used in it for the first time, which typically happens when someone adds Claude to the channel in Slack.

To check one channel from Slack's inventory, filter the list by Slack's IDs. List Slack Channels requires `slack_workspace_id`, and adding `slack_channel_id` narrows it to the channel. When both are supplied and one item comes back, the channel is set up, and the item gives you its ID in the Claude Tag API. List Slack Workspaces works the same way with `slack_workspace_id` alone.

In the Go SDK, those two parameters are spelled `SlackWorkspaceID` and `SlackChannelID`, and C# uses the same spelling. If another team reuses the logic, Java writes `slackWorkspaceId` and `slackChannelId`, whereas PHP capitalizes the suffix: `slackWorkspaceID` and `slackChannelID`.